**My Claude Code plugin has to install its own Node dependencies. How do I do that on first run and again only when `package.json` changes?**

Add a `SessionStart` command hook in `hooks/hooks.json`:

```json
{
  "hooks": {
    "SessionStart": [
      {
        "hooks": [
          {
            "type": "command",
            "command": "diff -q \"${CLAUDE_PLUGIN_ROOT}/package.json\" \"${CLAUDE_PLUGIN_DATA}/package.json\" >/dev/null 2>&1 || (cd \"${CLAUDE_PLUGIN_DATA}\" && cp \"${CLAUDE_PLUGIN_ROOT}/package.json\" . && npm install) || rm -f \"${CLAUDE_PLUGIN_DATA}/package.json\""
          }
        ]
      }
    ]
  }
}
```

The command compares `package.json` in the install directory (`${CLAUDE_PLUGIN_ROOT}`) with a copy in the update-proof data directory (`${CLAUDE_PLUGIN_DATA}`). When the copy is absent or different, it copies the file over and runs `npm install` there. A failed install deletes the copy. For marketplace-installed plugins, Claude Code installs eligible dependencies automatically, so the hook may be unnecessary.